**`"error"` and `"drop_block"` as prefix mismatch settings**

`"error"` is the default value of `thinking.block_binding.prefix_mismatch_behavior` on Claude Fable 5.2: a request that resends thinking blocks after an edit to `system`, `tools` or earlier messages gets a 400 error. Keep it in production when a mismatch can only mean a bug in your code. The alternative, `"drop_block"`, discards the affected blocks and lets the request continue without that reasoning:

```text
anthropic-beta: thinking-binding-controls-2026-08-01
thinking.block_binding.prefix_mismatch_behavior = "drop_block"
```

The beta header is required. Because dropped blocks can raise output tokens, `"drop_block"` is a stopgap.